Two administrators at a media company compare notes and find a mismatch. Using different API keys, they each pulled the list of what Anthropic has told their organizations, and one of them sees an entry that the other does not.

The behavior of List Review Notices in the beta Compliance API on the Claude platform can account for this:

```
GET /v1/compliance/review/notices
```

The endpoint lists Anthropic's notices to the organizations that the API key can reach, newest first by default. It applies one further condition. A notice has a `case_ids` field, and the notice is returned only if the API key can read every case in its `case_ids`. Being able to read some of those cases is not enough. The administrator with the shorter list should check whether his key reaches the same organizations and whether it can read all the review cases that the missing notice names.